**Q: When a lead gets converted in Zoho CRM, does it just change status and stay in the lead list? I'm reading through how Anthropic's Small Business plugin handles this.**

It doesn't stay. The shared CRM-of-record reference in Anthropic's Small Business plugin (`small-business/shared/crm-of-record.md` in the knowledge-work-plugins repository) says Zoho turns a converted lead into three records: a Contact, an Account and a Deal. The original lead then leaves the open pool, meaning the set of leads still being worked. That fits the way Zoho models leads in the first place. According to the same reference, they live in a `Leads` module of their own, whereas HubSpot treats a lead as a contact filtered by `lifecyclestage`.